A mismatch between wrapper and native SDK versions is the cause to suspect when a Zoom Video SDK Web app behaves inconsistently after an update. If media state gets stuck, the candidates are the binding or order of listeners, or else a permission or device problem. For a join that fails right away, the token may be invalid or expired, or the session fields may not match. These three mappings form step 7, "Fast Decision Tree", of the "Video SDK Web 5-Minute Preflight Runbook" in the Zoom plugin for Claude.